**A catalogue-tagging loop set to remember for too long**

An online furniture shop runs an agent that labels products through rapid tool calls, each a few seconds after the last. A cautious developer chose the longest storage time available for the shared instructions and history, assuming longer was safer.

With Claude prompt caching, that choice only adds cost here. When turns arrive seconds apart, the 5-minute default is the right duration on any Claude model. The entry doesn't expire between such turns, so the 1-hour duration buys nothing, yet it charges 2x the input price for cache writes instead of 1.25x.

Anthropic measured the gap on a small bug-triage agent with no pauses. The default cost about 19% less than the 1-hour setting on Claude Sonnet 5.5, and about 15% to 18% less on Claude Opus 5.5. New tagging runs should start on the 5-minute default.